**What the Claude Tag workspace resource manages, and what its first apply clears**

*Question: Does `anthropic_beta_claude_tag_slack_workspace` start from a blank slate? I'm an experienced Terraform user and want to know what I'm taking over.*

You're taking over something that exists. This resource in Anthropic's Terraform provider manages the Claude Tag settings of a Slack workspace that's already set up, for example one that an organization owner connected.

Because the workspace may have stored settings, the first apply matters. It clears any stored setting that `settings` leaves out, those values can't be restored, and clearing them can turn Claude on or off. Either write each setting that you want to keep, or import the workspace instead. The resource calls the Claude Tag API, a beta available to Claude Enterprise organizations only.